With `stack/openshell`, part of the openshell-policy reference in `anthropics/claude-quickstarts`, every sandbox's supervisor container holds the gateway client certificate. `make pki` makes one client certificate, and `gateway.toml` names it as the Docker driver's `guest_tls_cert`. The supervisor ends TLS and parses the agent's traffic, so a bug there would put the certificate in the agent's hands. The reference's `ARCHITECTURE.md` says a second certificate for supervisors, with a subject the gateway maps to no user, would close the gap. Which subject that is needs NVIDIA's word and is listed as an open point.